A podcast-transcript search service moved its trace collector to a new domain and left a forwarding rule at the old one. Browsers follow the rule without complaint, but traces of its Claude API calls have stopped.

The Claude API doesn't follow redirects when it delivers OpenTelemetry spans. If a *destination*, the configured OTLP endpoint, answers with a redirect, the delivery error is "Redirect (status 3xx)". A `3xx` response also makes the API disable the destination.

The remedy is to give the destination the URL that the endpoint redirects to. On the destination's page in the Claude Console, the developer updates the **OTLP endpoint URL** and clicks **Save**. Because the host changes here, the header values must be entered again, and any **Traces endpoint URL** needs the same new host or must be cleared. **Send test** checks the fix, and **Enable** resumes export.